**My provisioning script sometimes retries. If it enables the same federation rule for the same workspace twice, do I get a duplicate or an error?**

You get neither. On the Claude API, enabling a workload identity federation rule for a workspace with `POST /v1/organizations/federation_rules/{federation_rule_id}/workspaces` is idempotent, meaning a repeated call leaves things as the first call did. When the rule is already enabled for the `workspace_id` you send, the endpoint hands back the existing enablement. A retry in your script can therefore resend the same request without first checking whether the rule was enabled. Archived rules are an exception to keep in mind: this endpoint rejects them with HTTP 400.